**Dispatch memory after the retirement**

Dispatch memory does not move unless its owner chooses to move it. Dispatch was the limited beta feature of Claude Cowork that let a user message Claude from a phone and have it work on their computer, and it has been retired. The retirement did not carry a user's Dispatch memory anywhere automatically. To learn how to keep it, read "What happened to Dispatch in Claude Cowork" at https://support.claude.com/en/articles/13947068.